A 400 in reply to a `user.message` on a Claude Managed Agents session can mean the session is at `requires_action`, with a call waiting on the client, or at `budget_reached`, paused at its budget. Sessions using async tools usually take the message in the waiting-on-client case. Otherwise both states admit only settle events, the kind that start no new work, such as `user.custom_tool_result` or `user.tool_confirmation`.